An `active` data retention exemption status on a Claude API user profile is the signal to route that end customer's requests through the vendor's workspace with zero data retention (ZDR). The status doesn't apply ZDR by itself. ZDR takes effect for the end customer, who is one of the vendor's own customers, only after the vendor moves the traffic, and the vendor should tell them this.